**Where did the Cookbook's insurance ticket classifier still go wrong after RAG and chain-of-thought?**

Only in billing. In the Claude Cookbook guide "Classification with Claude" (May 19, 2024), the version combining RAG (retrieved example tickets in the prompt) with chain-of-thought (step-by-step reasoning before the label) scored 1.00 for both precision and recall in 8 of its 10 categories on the 68-ticket test set.

The two exceptions were:

- **Billing Disputes:** precision 0.82, recall 1.00. Some tickets given this label belonged elsewhere.
- **Billing Inquiries:** precision 1.00, recall 0.67. Some real inquiries were not labeled as inquiries.

Precision is the share of predictions for a label that were right, and recall is the share of that label's true tickets that were found. Overall accuracy was 0.97.